Evaluation results for Agent Skills, the packaged instructions used by Claude, signal which lifecycle action to take. Declining trigger accuracy calls for an update to the Skill's description or instructions. Coexistence conflicts, in which Skills degrade one another, call for consolidating the overlapping Skills or narrowing their descriptions. Consistently low output quality calls for rewritten instructions or added validation steps. Failures that persist across updates mean that the Skill should be deprecated.